"If I turn on tracing, will it end up inside my variable?" That worry stopped a developer at a veterinary clinic software company from troubleshooting a script that creates an agent and saves its ID.

With the `ant` CLI for the Claude API, the trace and the result travel separately. The `--debug` flag writes the full HTTP request and response to stderr, the error stream, rather than to standard output. Shell command substitution captures standard output, so the variable receives only the ID. The trace can be redirected to a file:

```bash
AGENT_ID=$(ant --debug beta:agents create \
  --name "Clinic Helper" \
  --model '{id: claude-opus-5-6}' \
  --transform id --raw-output 2> trace.log)
```

Here `--transform id` selects the field and `--raw-output` strips its JSON quotes. Agents are a beta resource, hence the `beta:` prefix. The file `trace.log` holds the headers and bodies, with API keys redacted.